**New to this. There's a variable called `CLAUDE_CODE_ENABLE_TELEMETRY`. If I leave it unset on my self-hosted runner, does that keep Claude Code from sending analytics to Anthropic?**

The name is misleading for your purpose. `CLAUDE_CODE_ENABLE_TELEMETRY` turns on Claude Code's OpenTelemetry export, which sends data to a collector that you run. It has no control over Anthropic's analytics.

In a Claude Code self-hosted environment (public beta on Team and Enterprise plans), the session child processes send operational telemetry to Anthropic until you turn it off. For that, use the general Claude Code controls, such as `DISABLE_TELEMETRY`, and set them on the runner process that executes the sessions.